**Reattaching folders that the Claude Enterprise migration skipped**

Users sometimes need to attach folders by hand after Claude Desktop migrates their work from a cloud provider to Claude Enterprise. The files stay where they were, and only the connection to the migrated work is missing. An administrator can't restore that connection with a later configuration fix, because folders excluded during the migration by `allowedWorkspaceFolders` don't come back when that list is changed or removed.